**`client.beta.sessions.events.stream`**

`client.beta.sessions.events.stream(session_id)` gives an iterable of events from a Claude Managed Agents session, through the beta namespace of the Anthropic Python SDK. A caller loops over it and branches on each event's `type`. The types include `agent.message`, whose `content` holds text blocks, along with `agent.tool_use`, `session.status_idle` and `session.status_terminated`.

```python
for ev in client.beta.sessions.events.stream(session_id):
    t = ev.type
    if t == "agent.message":
        for b in ev.content:
            if b.type == "text" and b.text.strip():
                print(b.text)
    elif t == "agent.tool_use":
        print("Running analysis...")
    elif t == "session.status_idle":
        break
    elif t == "session.status_terminated":
        break
```